**Comparison: the `/build-dashboard` layout plan and its HTML template**

The build-dashboard skill in Anthropic's Data Analyst plugin describes a dashboard both as a layout to adapt to the content and as a base HTML template. The two line up region by region inside an element with the class `dashboard-container`.

| Region | Layout guidance | Template element |
|---|---|---|
| Header | Filters sit in the header or a sidebar, depending on complexity | Header with the title and filters |
| Top | 2-4 KPI cards for headline numbers | `kpi-row` section |
| Middle | 1-3 charts for trends and breakdowns, with the largest area for the primary chart | `chart-row` section |
| Bottom | Optional sortable, scrollable detail table for drill-down | `table-section` section |

The template also ends with a footer showing "Data as of:".

Structure and styling have separate specifications. For structure, the single file uses semantic HTML5 with a responsive grid built in CSS Grid or Flexbox. It contains filter controls (dropdowns, date pickers and toggles), KPI cards, chart containers and a data table with sortable headers. For styling, the skill asks for a card-based layout with subtle shadows, clean whites and grays with accent colors for data, system fonts for fast loading, and print-friendly styles.

The template's head loads two scripts from cdn.jsdelivr.net, each pinned to a version and carrying a sha384 `integrity` hash plus `crossorigin="anonymous"`:

```html
<script src="https://cdn.jsdelivr.net/npm/chart.js@4.5.1" integrity="sha384-jb8JQMbMoBUzgWatfe6COACi2ljcDdZQ2OxczGA3bGNeWe+6DChMTBJemed7ZnvJ" crossorigin="anonymous"></script>
<script src="https://cdn.jsdelivr.net/npm/chartjs-adapter-date-fns@3.0.0" integrity="sha384-cVMg8E3QFwTvGCDuK+ET4PD341jF3W8nO1auiXfuZNQkzbUUiBGLsIQUE+b1mxws" crossorigin="anonymous"></script>
```